**Q: Reading a teammate's Claude Managed Agents code in Java, I see `url`, `mountPath` and `authorizationToken` on a GitHub builder. Is `mountPath` a subfolder inside the repo? And is the token my Anthropic key?**

Neither guess is right. On `BetaManagedAgentsGitHubRepositoryResourceParams.builder()`, part of the Anthropic Java SDK's beta Managed Agents API, the three setters mean the following:

- `.url(...)` identifies the repository by its URL, such as `"https://github.com/org/repo"`.
- `.mountPath(...)` is where the repository is mounted for the session, such as `"/workspace/repo"`.
- `.authorizationToken(...)` is a GitHub token, such as `"ghp_your_github_token"`.

Your Anthropic credentials are a separate matter: the client resolves them from the environment when you create it with `AnthropicOkHttpClient.fromEnv()`.